Every Monday, a front-end developer's spending chart at an architecture firm crashes. Nobody uses Claude over the weekend, and his code reads the first cost item of each day without checking whether one exists.

His chart is fed by the Claude API's legacy cost report, `GET /v1/organizations/cost_report`, which returns a `BetaCostReport` object. Its `data` array lists time buckets oldest first, one per `bucket_width` interval, which is a day. Intervals with no costs are included, and their `results` list is empty:

```json
{
  "ending_at": "2025-08-03T00:00:00Z",
  "results": [],
  "starting_at": "2025-08-02T00:00:00Z"
}
```

He should plot an empty list as zero, and he doesn't need to insert quiet days himself. Each bucket carries RFC 3339 timestamps: `starting_at` is inclusive and `ending_at` is exclusive, so he labels each day by `starting_at`. New integrations should use `GET /v1/organizations/analytics/cost`.